**Australia and New Zealand surely have Claude, but I do fieldwork on small Pacific islands. I'm guessing those were left out?**

Many of them are included. Australia and New Zealand are supported, and so are thirteen other locations in Oceania. In Melanesia, Claude can be accessed in Fiji, Papua New Guinea, the Solomon Islands and Vanuatu. In Polynesia, it is available in Samoa, Tonga and Tuvalu. Farther north, the supported places are Kiribati, the Mariana Islands, the Marshall Islands, Micronesia, Nauru and Palau. If a field site lies in some other island territory, look for its name in the Claude Help Center article "Where can I access Claude?".